**Claude reports that Outlook, OneDrive, SharePoint, or Teams is out of reach**

This reply from Claude in Claude Desktop traces back to the member's own earlier action: disconnecting the Microsoft 365 connector, or turning it off during a previous chat. Starting a fresh chat does not bring it back. In Claude for Government, recovery takes two steps. First, the member visits **Plugins > Connectors**, named **Customize > Connectors** on earlier versions, and selects **Connect** if that option appears. Second, in a new chat, the member opens the **+** menu and switches on **Microsoft 365**.